**`#next_message` (Anthropic Ruby SDK, beta tool runner)**

`#next_message` gets one message at a time from the Anthropic Ruby SDK's beta tool runner, the automatic tool loop created with `client.beta.messages.tool_runner`. It is meant for manual, fine-grained control: your code asks for each step and can decide whether to continue. The usual pattern wraps the call in `loop` and breaks when the result is `nil`:

```ruby
loop do
  message = runner.next_message
  break if message.nil?
  # Process message and decide whether to continue
end
```